Anthropic Skills are the built-in category of Skills, the folders of instructions, scripts, and resources that Claude loads for specialized tasks. Anthropic creates, tests, and maintains them. They include enhanced document creation for four file types: Excel, Word, PowerPoint, and PDF. Claude invokes an Anthropic Skill automatically when it is relevant, so a person does not need to do anything special to call one, provided Code execution and file creation is enabled.